At a university IT desk, Marit fields three recurring complaints about Model Context Protocol (MCP) servers. Staff paste server addresses into their tools one at a time. Nobody's software can list which servers the university's domain offers. Her attempt at an inventory script stalls because it must be configured for, and connected to, each server before learning anything.

These match the three pain points that SEP-2127, the proposal created on 2026-01-21, names for MCP Server Cards. Users must manually configure transport URLs for each server. Clients cannot automatically discover the MCP servers available on a domain. Runtime discovery requires a configured transport and a live connection, so it cannot support domain crawling, indexing or pre-connection configuration.

Server Cards are structured metadata documents readable without connecting. Marit can publish one per server and link to or embed them in an AI Catalog, which handles domain-level discovery.